When a new person from the directory hasn't been added to Claude for Government, or an existing member remains **Unassigned** or on their current tier despite a group mapping, the destination tier may have no free seats. For a new person, that is their mapped or marked seat tier; for an existing member, it is their mapped one. Provisioning makes another attempt when the directory updates the person's entry and whenever a change to seat allocations or mappings starts a full reconciliation.